Which Managed Agents session gets deleted by the Claude API's beta Delete Session endpoint is decided by the URL path. The caller puts the ID of the target session, as a string, in the last segment of the route `/v1/sessions/{session_id}` and sends the request with the DELETE method. Deletion is permanent. That last segment is the endpoint's single path parameter, and its name is `session_id`.